**Q: I figured repos granted in Claude Tag default to read-only until I allow writes. Is that right? And can any grant be locked down?**

It's the other way around. A GitHub repository starts at **Read and write** the first time you grant it. To restrict it, an Owner or a Claude Tag admin sets the level in **Organization settings > Claude Tag**, under **Claude's access**, either in a bundle or for a place on the GitHub page.

Two kinds of grant can't be made **Read-only**. The **Every repository in** option, which covers all repositories in an account's Claude GitHub App installation, is always **Read and write**. So are repositories on a registered GitHub Enterprise host. Any other repository can take either level.